**Q: I thought a Claude Code hook matcher could only name a tool, like Bash. So there's no way to target just `npm test`?**

There is a way. A matcher, the field that filters what triggers a Claude Code hook, can include arguments for finer control. Anthropic's December 11, 2025 hooks article shows this with PermissionRequest, the hook that fires before a permission dialog appears:

```json
{
  "hooks": {
    "PermissionRequest": [
      {
        "matcher": "Bash(npm test*)",
        "hooks": [
          {
            "type": "command",
            "command": "/path/to/validate-test-command.sh"
          }
        ]
      }
    ]
  }
}
```

The matcher `"Bash(npm test*)"` is paired with a validation script, and Anthropic describes the example as auto-approving any Bash command that starts with `npm test`.